**Which directory and which images do you start from?**

Work from the top directory of the archive that matches the self-hosted Claude Managed Agents release now running, with all sandbox images, custom ones too, already built using that archive's scripts and `ant` version. Skipping that build means new sandbox pods can't run a single session. From there you set `$REGISTRY`, `$TAG` and `$PLATFORM`, push a freshly built `cma-filesync` image, change the sandbox values file of every environment, and upgrade each environment's sandbox chart. Those four steps turn on file copying on Kubernetes for the preview Files API.